# Marketplace sources and plugin sources in Claude Code

Claude Code plugin marketplaces use two kinds of source object. A *plugin source* sits in a plugin entry of `marketplace.json` and says where that plugin is fetched from. A *marketplace source* says where the `marketplace.json` file itself is fetched from.

Marketplace sources come about in three ways. Running `claude plugin marketplace add` makes Claude Code build one from the string you pass. In the `extraKnownMarketplaces` setting, you write it by hand as the `source` object. Administrators also write them in two policy lists: `strictKnownMarketplaces`, the allowlist, and `blockedMarketplaces`, the blocklist.

Three type names change meaning between the two kinds of source.

**`url`.** As a marketplace source it is a direct link to a `marketplace.json` file, and its fields are `url`, `headers`, and `headersHelper` (the last requires Claude Code v2.1.238 or later). As a plugin source it names a git repository to clone, and its fields are `url`, `ref`, and `sha`.

**`git`.** This type is a repository to clone, with `url`, `ref`, `path`, and `sparsePaths`. It is a marketplace source only; there is no `git` plugin source.

**`github`.** Both kinds point at a GitHub repository through `repo` and `ref`. The marketplace form adds `path` and `sparsePaths`. The plugin form adds `sha` and has no `path`.

A practical consequence is that a git repository identified by URL needs a different type in each place. This marketplace source clones a repository to find the marketplace file:

```json
{ "source": "git", "url": "https://git.example.com/team/plugins.git" }
```

This plugin source clones a repository to get a plugin:

```json
{ "source": "url", "url": "https://git.example.com/team/formatter.git" }
```